**I only edited a tool description in my commerce agent. I can skip the regression set for that, right?**

No. In the run pattern of the commerce-evals skill, part of the commerce-builder plugin in anthropics/commerce-agents, the regression set runs on every merge to the agent, a skill, a tool description, or a fixture. A tool description is named in that list, so your edit counts, and so would a change that touches only fixture data. Each case in the regression set is run over several trials, not once, and the result is decided by a pass threshold set per eval set. The repository ships no eval harness, so the regression set is one you write against your own catalog, orders, and fixtures.